For threshold compaction, the beta that automatically summarizes older context in Claude Messages API requests at a token threshold, the two data handling columns do not match. Zero data retention reads "Eligible", with the note that restrictions apply to Covered Models. HIPAA reads "Not eligible". Both statuses concern the same endpoint, `/v1/messages` with `context_management`, so one cannot be inferred from the other.